**Side by side: platform-held and customer-held storage in EFS**

With Enterprise Frontier Safeguards (EFS) on Claude Models on Google Cloud (Google managed), retained prompts and responses go to a Cloud Storage bucket that has an encryption key. EFS is in beta, which Google Cloud calls Preview. A platform, meaning a company that serves Claude to its own end customers, holds the bucket and key by default, but an end customer can hold their own.

| | Platform holds them | End customer holds them |
| --- | --- | --- |
| Who is served | All end customers in the project share the bucket and key for each region | The end customer whose user profile carries the settings |
| How they are set | An admin saves them | The platform sets them on the profile with the data controls API (beta) |
| Where Safety Cases land | The platform's bucket | The end customer's bucket |
| After a change | The platform keeps a replaced bucket or key working until it expires | The holder keeps it working in Google Cloud after it is replaced, removed, or turned off through the API |

A user profile is the record that identifies an end customer on each request. A Safety Case appears when automated review finds possible misuse.

The last row has one cause in both columns: Anthropic still needs the earlier bucket or key for data that is already stored. Turning a key off through the API therefore does not free the customer to disable it in Google Cloud.

Before choosing the right-hand column, the platform asks its Anthropic account team for the full steps. Its data controls API updates must use an access token belonging to a user or service account that has the admin role in the platform's Anthropic organization. A 404 error from those calls is a matter for the account team.